Every Friday, a developer at a stationery shop lists the product agent's saved notes and compares them with last week's list to see what was thrown away. By the time he spots a bad removal, it has already happened.

Claude Managed Agents (beta) has a dry-run setting for memory stores in self-hosted sandboxes. On the TypeScript `EnvironmentWorker`, set `memorySyncDeletions` to `"log_only"`. Python uses `memory_sync_deletions="log_only"`, and Go uses `environments.MemorySyncDeletionsLogOnly`.

In this mode the worker runs the same checks as the default `"enabled"` mode, which deletes a memory from the store once a later sync confirms the local file is still gone. It then only logs what it would have deleted. Uploads and downloads continue unchanged. He can read those logs until he trusts the enabled mode. The `ant` CLI worker always uses the defaults, so this needs an SDK worker.